**Search Versus Calculators in the BiggerPockets Plugin for Claude**

The BiggerPockets plugin for Claude provides nine tools. Seven are deal calculators, one is `search`, and the remaining one is `health_check`. Search and the calculators differ in purpose and in who may use them.

**What they share.** Both depend on the same connection step: the user signs in with a BiggerPockets account.

**Who has access.** Content search works for all members. The deal calculators are limited to users with BiggerPockets Pro or an active free Pro trial.

**What the calculators cover.** They are the same calculators investors use on BiggerPockets.com, and the tool names correspond to the calculator types:

- Buy-and-hold rental: `rental_calculator`
- BRRRR: `brrrr_calculator`
- Fix-and-flip: `flip_calculator`
- Wholesale: `wholesale_calculator`
- Rehab estimate: `rehab_estimator_calculator`
- Mortgage payment: `mortgage_calculator`
- The 70% rule: `seventy_percent_rule_calculator`

**What search returns.** Where the calculators produce figures about a deal, search produces pointers into BiggerPockets' written content. Its results blend two kinds of match, semantic (by meaning) and keyword (by wording). Each one is labeled with its source, title, link, and relevance score, which lets a user follow any answer back to the original thread.

A member without Pro or an active trial can therefore read what BiggerPockets' content says about a strategy but cannot run the calculator for it.